**Questions developers ask before speeding up a Claude API application**

*Do I have to spend money to learn where the time goes?*
Not at first. Evidence comes from three places, and ordered by cost they are the application's timing logs, its code, and a timed baseline run. The first two are unbilled. The baseline run sends real requests and spends real API money, so it waits until whoever pays has said yes.

*If my logs are good, why read the code?*
Logs leave out structure, and the code is the only place to find it. The request-building code and the agent loop show what each call sends and whether it is cached, how many calls one task makes, what happens between those calls, what the model writes including its thinking, and what the user sees in the meantime.

*Should I turn on streaming?*
That depends on who is waiting. When a person watches the response arrive and the code doesn't stream yet, streaming is worth proposing. Expect it to reduce the wait that person feels more than the total time. When nobody watches the caller's output, streaming is not a relevant latency change.

*Should I try every optimization available?*
No. A lever is one kind of change that can shorten a wait, such as prompt caching or lower effort, and most levers won't earn a place on a given workload. Match them to the workload's shape: a long prompt reread on every call points to prompt caching, while thinking that makes up most of the output points to lower effort. A short list with a reason beside each entry is more useful than a complete one. A lever that fits but costs money stays on the list, marked as costing more.